**I listed our rate limits and no group is labeled "Claude Opus 5.6". Does that mean it has no limit?**

No. In Claude's Rate Limits API, a group's `display_name` is only a label, and an entry may cover models the label never mentions. Membership is shown by the `models` list. In Anthropic's sample response from `/v1/organizations/rate_limits`, one entry includes these fields:

```json
{
  "group": {
    "type": "model_group",
    "id": "rlg_01Hq7YkP3mZ9dTwRx4cVbN2s",
    "display_name": "Claude Opus 5.5"
  },
  "models": ["claude-opus-5-5", "claude-opus-5-6"]
}
```

Although the label says "Claude Opus 5.5", both `claude-opus-5-5` and `claude-opus-5-6` count against that entry, so Claude Opus 5.6 and Claude Opus 5.5 draw on one set of limits. Search `models` for your model string rather than matching on `display_name`, which can change.